Researchers who want to run full analyses with Claude, query databases and keep a trace of each step between data wrangling and publication can do so without a separate science model. Anthropic instead layers scientific skills, tools, database connections and access to computing resources on top of the Claude models already in a subscriber's plan. That offering is Claude Science, a public beta product billed as "Your research partner for rigorous science."